A mobile game studio has wound down a prototype team. A developer's cleanup script cleared the repositories that the team let Claude use from Slack, saw nothing left, and marked the ticket "no code access remains."

That conclusion goes further than the data allows. The script used the Claude Tag API (beta, Claude Enterprise organizations only) on a Claude Tag Bundle, which can give Claude GitHub access wherever it is attached in Slack. A Bundle has a write access list, `repositories`, and a read-only list, `read_only_repositories`. Even when both are empty, the Bundle can hold access that the lists leave out. Access to a personal account's repositories is one example.

The script can truthfully report that both lists are empty. It shouldn't close the ticket as proof that the Bundle grants no repository access.